`startShareCapture()` begins screen share capture in the Windows Meeting SDK example of the partner-built Zoom plugin, part of Anthropic's knowledge-work-plugins repository. It runs four steps in order. First it calls `StartRawRecording()`, then `createRenderer(&g_shareRenderer, g_shareDelegate)`. Next it gets the sharing user's ID and stops if that is 0. Last, it subscribes the renderer. Every SDK call returns an `SDKError` that is compared with `SDKERR_SUCCESS`.

```cpp
SDKError err = g_recordController->StartRawRecording();
if (err != SDKERR_SUCCESS) return;

err = createRenderer(&g_shareRenderer, g_shareDelegate);
if (err != SDKERR_SUCCESS) return;

unsigned int userId = getSharingUserId();
if (userId == 0) return;

err = g_shareRenderer->subscribe(userId, RAW_DATA_TYPE_SHARE);
```

The log statements are omitted above.